A language-tutoring app summarizes every chat after exactly twenty messages. Short drills get condensed too early, while essay reviews grow huge. The developer wants size to be the trigger.

On-demand compaction on the Claude API (beta header `compact-2026-09-04`) returns a summary block that replaces earlier messages. It can be requested after any completed turn, so the timing belongs to his code. To estimate the next request, he adds the last response's input and output tokens, because the reply is sent next time too. In Python, without prompt caching:

```python
conversation_tokens = response.usage.input_tokens + response.usage.output_tokens
if conversation_tokens > COMPACT_AT_TOKENS:
    summary = client.beta.messages.create(
        model="claude-opus-5-6",
        max_tokens=16000,
        system=SYSTEM,
        betas=["compact-2026-09-04"],
        messages=history,
        compaction={"type": "summarize"},
    )
```

Sending the same messages to the token counting endpoint is another way to measure. He chooses `COMPACT_AT_TOKENS` himself and keeps it below the model's context window, since the conversation must still fit when it is compacted.